When a Jira Cloud project has only a small list of versions, a client can fetch all of them at once, unpaged, from the path ending in the plural `versions`. When paging is wanted, the path ends in the singular `version` instead. According to the jira-api skill in Anthropic's claude-tag-plugins repository, the full endpoints are `GET /rest/api/3/project/{keyOrId}/versions` for the unpaged list and `GET /rest/api/3/project/{keyOrId}/version` for the paged one.

```
GET /rest/api/3/project/PROJ/version
```